# Design note: three controls over model availability in Claude Code on Amazon Bedrock

Claude Code deals with unavailable models at two moments: at startup, when it checks that the account can use the models it plans to run, and mid-session, when Amazon Bedrock rejects the model in use. Three controls adjust this, and each answers a separate question.

**Which models may the startup checks land on?** When nothing is pinned and the default model isn't available, the checks fall back to an earlier model version for that session, or to a Sonnet model if no Opus version is available. An organization confines both the checks and this fallback to what its `availableModels` list permits by setting `enforceAvailableModels` in managed settings. The control covers the Amazon Bedrock Invoke API and requires Claude Code v2.1.287 or later.

**Should a refusal be remembered?** A model that the account can't invoke at startup can be remembered as refused on that machine for up to a day. After an administrator re-enables a current default model, a user regains it by starting Claude Code at least ten minutes after the last check. Setting `CLAUDE_CODE_SKIP_MODEL_ACCESS_MEMORY=1` turns the remembering off.

**Should a rejected request switch models?** Claude Code can move a session to another model when Amazon Bedrock rejects the current one as unavailable. `CLAUDE_CODE_DISABLE_MODEL_ACCESS_FALLBACK=1` makes such requests fail instead, and any fallback model chain that was configured has to be removed as well.

| Control | Kind | Affects |
| :- | :- | :- |
| `enforceAvailableModels` | Managed setting | Startup checks and their fallback |
| `CLAUDE_CODE_SKIP_MODEL_ACCESS_MEMORY=1` | Environment variable | Remembered refusals |
| `CLAUDE_CODE_DISABLE_MODEL_ACCESS_FALLBACK=1` | Environment variable | Switching after a rejection |